**Effects of a more conservative posture or a new severance baseline**

More terminations flagged for escalation, more protective release language and stricter handling of restrictive covenants are the stated results of shifting risk posture from middle to conservative in Anthropic's Employment Counsel plugin. A change to the severance framework, such as 2 weeks per year becoming 4, carries through to `/termination-review`, whose severance calculations adopt the new baseline. Both outcomes are examples in the employment-legal `customize` skill, published in anthropics/claude-for-legal.